A freelance developer, Anton, knows that his invoice-fixing agent needs three rounds of tool use, so he limited it to three. The work gets done, but the run ends with an error and the summary that he wanted to show his client never appears.

The limit in question is the Claude Agent SDK option `max_turns` / `maxTurns`, which caps the number of turns, or passes through the agent loop, in the Python and TypeScript SDKs. Its value should count each turn with tool calls, plus one for the final text-only response. Without that extra turn, the run ends with a `ResultMessage` of subtype `error_max_turns` and no final response. Anton's three tool turns need a value of four:

```
max_turns=4
```